The time chart in the claude-tag-oncall plugin's charts reference begins with lanes, one per layer role that the subject actually has. Outermost first, the roles are caller, scheduler or control plane, worker, child tasks, deliberate waits and retries, and external dependencies. Lanes are named in the subject's own vocabulary, and absent roles are dropped so that no empty lane is drawn. Each lane's timeline is built from that layer's own primary source, Claude says which sources it used, and adjacent lanes are cross-checked: an outer interval must bracket the inner work it caused.